**Machine's still down, so there's no end time yet. In the claude-for-manufacturing downtime record I just put 0 for the minutes until it's fixed, right?**

No, leave it null. While `ended_at` is null and the machine is still down, `duration_minutes` is null too, and it is never computed as zero. The reason is ranking: in a log sorted by minutes, a zero would put an ongoing outage last, which the downtime record contract calls "exactly backwards." The contract describes this rule as `absent-is-not-zero.md`, another of the plugin's files, applied to one field. An ongoing stoppage handed from `breakdown-diagnosis` to `daily-production-report` looks like this:

```yaml
ended_at: null
duration_minutes: null
```